Anthropic's returns-analysis skill (repository anthropics/financial-services) tells Claude to ask for entry and financing inputs for a private equity deal, or to extract them from prior analysis. The entry inputs are entry EBITDA on a last-twelve-months (LTM) or next-twelve-months (NTM) basis, the entry multiple (EV / EBITDA), enterprise value (EV), net debt at close, equity check size, and transaction fees and expenses. The financing inputs are senior debt (as x EBITDA, with rate and amortization), subordinated or mezzanine debt if any, total leverage at entry (x EBITDA), and the equity contribution.